When a first draft of a visual needs a heading reworded, a box moved, or a color adjusted, the user can make the change by hand. Text is editable in place, elements can be dragged, resized, and aligned with layout controls, and spacing and color respond to sliders that Claude creates. Any element can also take a comment. These editing tools belong to Anthropic's Claude Design.